**Q: Our Microsoft admin says the Claude connector is approved. Can I verify from Claude's side what was actually approved, and how often should I bother?**

Yes, if you're on a Team or Enterprise plan. Claude can check which Microsoft permissions your tenant, meaning your organization in Microsoft Entra, has approved for the Microsoft 365 connector. The check is the **Test permissions** button in the connector's details under **Organization settings > Connectors**. There are two moments to run it: once after you finish setting up the connector, and again any time one of its tools fails with a permission error.